**Briefing: plugin auto-connect at Claude login (beta)**

Anthropic's Claude changelog entry of November 3, 2026 announced a beta in which plugins that an admin has set up connect automatically when members log in to Claude. A member sees no sign-in page for the plugin and does not have to re-authorize it. The automatic connection applies on eligible plans and to members whose email matches.

The feature is aimed at IT teams and admins on eligible Team and Enterprise plans. An admin configures a plugin one time, and an identity provider is not required to do so. From then on, matching members are connected as part of their Claude login.

Two conditions limit where auto-connect works. The plugin's MCP server has to accept Claude as a trusted issuer, and the connector's provider has to support the feature. A connector whose provider has not added support will not auto-connect. Developers who build plugins can add that support so that their plugin works with Claude-issued authorization.

Admins should know what Claude verifies when it makes the connection. Claude confirms that the person belongs to the organization and pairs members with accounts by email address. It does not evaluate SSO, MFA, or the sign-in rules that the connected app sets for itself.